**Q: I'm pretty new to the Anthropic Terraform provider. When I list my agents and look at their skills, what does each entry actually look like?**

The `anthropic_beta_agents` data source returns agents in a read-only list called `items`, and each agent has a `skills` attribute of type Attributes List. Every entry of `items.skills` has two read-only nested attributes, named `anthropic` and `custom`. The identifying fields are one level down: `items.skills.anthropic` and `items.skills.custom` each carry a `skill_id` and a `version`, both Strings. No `skill_id` is listed directly on the entry itself, so the path goes through either `anthropic` or `custom`. The provider, whose source address is `anthropics/anthropic`, is in public beta and may have breaking changes.